**Q: My understanding is that the `data-consolidate` skill in Claude for Manufacturing hangs its whole dataset off six identifiers. Have I got that right?**

Yes. The skill's join-keys reference names six join keys, meaning identifiers that should be common across a plant's systems:

1. Part number
2. Production work order number
3. Sales order number
4. Lot / batch number
5. Asset ID
6. Supplier ID / vendor number

Everything the consolidated dataset is built around hangs off one of these six. The word "should" matters: in practice the same part can be spelled differently in each system, so the skill normalizes a key for comparison before joining records on it.